`console.url`, the address that alert emails link to, belongs inside the existing `console` section if the settings file of your self-hosted Claude Managed Agents server has one. Add a `url` line there rather than writing a second section, since two `console` sections prevent the server from starting.

```yaml
console:
  url: https://cma.example.com
```

If you run the quickstart's mock sign-in provider, make this edit in `compose.config.oidc.yaml`.